**Which events open and close a tool call?**

*I'm tracking outstanding tool calls in a Claude Managed Agents session from Python. There seem to be several kinds of tool event, and my matching misses some. What's the full mapping?*

Three event types start a call in Anthropic's Python reference loop (beta sessions API, Python 3.11+, `anthropic` 2.19.0+): `agent.custom_tool_use`, `agent.tool_use` and `agent.mcp_tool_use`. Each is stored under its own `event.id`. Three result events close a call, and each points back through a differently named field: `user.custom_tool_result` uses `custom_tool_use_id`, `agent.tool_result` uses `tool_use_id`, and `agent.mcp_tool_result` uses `mcp_tool_use_id`.

```python
match event.type:
    case "agent.custom_tool_use" | "agent.tool_use" | "agent.mcp_tool_use":
        calls[event.id] = event
    case "user.custom_tool_result":
        states[event.custom_tool_use_id] = "closed"
    case "agent.tool_result":
        states[event.tool_use_id] = "closed"
    case "agent.mcp_tool_result":
        states[event.mcp_tool_use_id] = "closed"
```

`calls` and `states` are plain dictionaries keyed by call ID.